Four layers of provenance, namely description, code, conversation, and environment snapshot, accompany each artifact from Claude Science and show a reviewer how the result was produced. Such review is the typical arrangement in GxP-regulated settings, since the product is not a validated system. Before an output enters a publication, a regulatory submission, or a validated record, a qualified scientist or reviewer approves it, and the tool typically serves in research, analysis, and draft-support roles. Anthropic recommends that organizations deploying Claude Science also run their own CSV/CSA assessment of the process around it.